**`MessagesRequest` and `MessagesResponse` in the Rust MCP client**

`MessagesRequest` and `MessagesResponse` are the two structs through which `mcp-client-rust`, the Rust tutorial client for the Model Context Protocol (MCP), talks to Anthropic's Messages API. The request derives `Serialize` and carries `model`, `max_tokens`, `messages` and `tools`. The response derives `Deserialize` and keeps one field only, `content`, a vector of raw `serde_json::Value` blocks. `Message` is one conversation turn and `ToolDefinition` is a tool in Messages API form.

```rust
#[derive(Serialize)]
struct MessagesRequest<'a> {
    model: &'a str,
    max_tokens: u32,
    messages: &'a [Message],
    tools: &'a [ToolDefinition],
}

#[derive(Deserialize)]
struct MessagesResponse {
    content: Vec<Value>,
}
```